Anthropic-operated platforms are the ones covered by the dates on Anthropic's model deprecations page. There are four: the Claude API, Claude Platform on AWS, Claude Models on Google Cloud (Anthropic managed), and Microsoft Foundry. The dates are not always identical across them. When one of the four has a different date for a Claude model, the page states that date together with the platform's name.